Harder pushes on an unsolved problem start only at a set round and stop as soon as a full written proof or refutation of the goal turns up. In `/math-proof:siege`, the multi-agent skill of the math-proof plugin, this behaviour is the Escalation rule. When the [GOAL] claim has such a proof or refutation, items (a)–(c) of the rule no longer apply, and the audit rule together with the shrunken wave governs instead. The rule reaches the judge through the plan brief's `{ESC_WAVE}` placeholder, which stays blank until round ESC_ROUND.